Graham keeps a spreadsheet of the one-time credential links that his agency's owners have sent to teammates. Some were cancelled before anyone used them, and his list of outstanding links keeps showing those as open.

The Compliance API has an event for those cancellations. An agent proxy provisioning link lets a teammate submit a credential into an agent proxy profile without the owner role, and when an organization owner revokes one that is still unfilled, the feed records `ccr_agent_proxy_provisioning_link_revoked`:

```
GET /v1/compliance/activities?activity_types[]=ccr_agent_proxy_provisioning_link_revoked
```

The activity carries `link_id` and the `profile_id` of the profile the link targeted, such as `"capp_01HX..."`. Graham closes the row with the matching `link_id`. This activity describes unfilled links; a link revoked because an owner rejected the submitted credential is described by `ccr_agent_proxy_provisioning_credential_rejected`.